# GraphQL as an Alternative to Zoom's REST API

The Zoom plugin is a partner-built Claude plugin in Anthropic's knowledge-work-plugins GitHub repository, made for planning, building and debugging Zoom integrations. Its rest-api skill carries a reference titled "Zoom GraphQL API (Beta)", which presents GraphQL as a second way to reach Zoom data. In place of many fixed endpoints, the Zoom GraphQL API offers one endpoint that handles both queries (reads) and mutations (writes), and the client asks for exactly the data it needs.

The reference draws the contrast along several lines. Zoom's REST API has 600+ endpoints, and each returns a fixed set of data. An application that needs several resources sends several requests, and over-fetching, meaning receiving more data than was wanted, is common. With GraphQL the client names the exact fields, several resources arrive in a single request, and over-fetching is described as eliminated.

Schemas are treated differently as well. For REST a schema is optional and takes the form of OpenAPI. For GraphQL it is mandatory and strongly typed. The reference rates the learning curve as lower for REST and higher for GraphQL.

Two conditions limit the comparison. The GraphQL API has beta status and requires signup, which is done at https://beta.zoom.us/key/GRAPHQL. Coverage is also incomplete: the reference notes that not all REST endpoints are available in GraphQL yet.